An unknown key in the settings file is fatal for a self-hosted Claude Managed Agents server: it doesn't start, and its error message says where the key is. What to do next depends on the key. If the rejected setting is one that the self-hosted documentation shows, upgrade the server. For a reference while you edit, open `cma-server.example.yaml` at the top of the archive, which annotates the common keys.